A nonprofit's weekly reporting script reads from Anthropic's Compliance API and aborts the whole run on any server error. Rerunning it by hand usually works, so the maintainer wants a sound rule for trying again automatically.

A Compliance API 500 that lacks the `x-should-retry: false` response header is transient. The script should retry it with exponential backoff, starting at 1 second and doubling up to 60 seconds. A 500 that has the header is deterministic and should not be retried. The wait can be computed in Python, with `attempt` counting from 0:

```python
delay = min(2 ** attempt, 60)
```

The same backoff applies to 502, 503, 504 and 529 responses, apart from a few specific 503s: certain local session 503s, those with error code `deletion_not_run` and `x-should-retry: false`, those with code `organization_data_location_unknown`, and Security posture 503s.